Busy hours of the day count somewhat less than quiet hours, and neither the number of sessions nor the number of organizations shows total usage or growth. Both caveats come from an hourly ceiling on how many sessions could be collected, known as rate-capping. Anthropic attached these warnings to "How people are using Claude Cowork," its analysis of Claude Cowork sessions from May 11–31, 2026, whose figures are shares of the sample rather than volumes.